**I'm new to Ruby and reading the MCP client example. `initialize` sets everything to nil, so where does the Claude client actually get created, and where does the key come from?**

The setup is lazy, meaning the object is built the first time it is needed. In the Ruby version of the Model Context Protocol (MCP) "Build an MCP client" tutorial (docs version 2026-07-28), the `MCPClient` class starts with nil references for `@mcp_client`, `@transport` and `@anthropic_client`. A private method creates the Anthropic Ruby SDK client on first use and reuses it afterwards:

```ruby
def anthropic_client
  @anthropic_client ||= Anthropic::Client.new(api_key: ENV["ANTHROPIC_API_KEY"])
end
```

The key comes from the environment. The `dotenv` gem, loaded with `require "dotenv/load"`, reads environment variables from your `.env` file. Keep `ANTHROPIC_API_KEY` secure and add `.env` to `.gitignore`.